`CONNECTORS.md` is a file at the root of a Cowork plugin, created when the plugin references external tools by category rather than by specific product. The template in Anthropic's create-cowork-plugin skill explains that `~~category` is a placeholder for whatever tool the user connects, calls plugins tool-agnostic, and ends with a table:

```markdown
| Category | Placeholder | Included servers | Other options |
| --- | --- | --- | --- |
| Chat | `~~chat` | Slack | Microsoft Teams, Discord |
| Project tracker | `~~project tracker` | Linear | Asana, Jira, Monday |
```